Every Friday, a communications officer at a regional theatre has to tell her boss how the ticket ads performed. The numbers sit in several separate exports, and turning them into one readable note eats her afternoon.

She can hand that work to `ads-results-recap`, one of the skills in PaidSync.ai's Google Ads and Meta Ads Skills plugin in the Claude marketplace. The listing says it writes a clear results recap for a week, a month or any other period, drawing across exports from Google Ads, Microsoft, Meta, LinkedIn and GA4. The recap is written for the owner, a boss or a client, so her Friday reader is one of its intended audiences. She provides the exports and asks with one of the prompts the listing gives, such as "how did we do" or "weekly report".